**Q: I'm new to MakeBox for Pinterest in Claude. Which part links my Pinterest account, and can it tell me how many Pins I get per month?**

That is the job of `connect-pinterest`, one of the components in the MakeBox for Pinterest plugin. It checks your MakeBox for Pinterest account and can connect a Pinterest account or disconnect one. It also explains the plans, the monthly Pin allowance and errors. So the same component answers both of your questions, and it is the one to turn to when an error message appears and you want it explained.